After an error halts a newsroom's publishing agent, the developer sends a quick "continue" message and expects the open scripts to carry on. They all end instead.

This follows a rule of Claude Managed Agents (beta) with async tools, where scripts make the agent's tool calls. An `exhausted` error is a `session.error` event whose `retry_status` has the type `exhausted`. When one comes from outside a model request as a thread starts to run again, the thread can go idle with `retries_exhausted` while scripts are still open. The server ends all of those scripts when the thread next runs, even those that wait on the client. Ending a script closes its open calls with a result whose `is_error` is `true`, and a later answer has no effect on a closed call. The newsroom app should withdraw any pending editor prompts tied to those scripts and watch for the error results.